# Troubleshooting the browser use tool

These entries cover integrations of `browser_toolset_20260801`, the Claude API client toolset whose member tools your executor runs in your own browser.

**A call names a member you disabled.** Setting `"enabled": false` in the entry's `configs` object only takes the member out of the definition the model receives. On supported models such as `claude-sonnet-5-5`, this does not rule out a call to it. Have the executor return an error result for that call.

**Your tab results carry a confirmation message or screenshot.** A successful `new_tab`, `list_tabs`, `switch_tab`, or `close_tab` returns exactly one `browser_state` block, the content block that lists open tabs. Remove any text or image from those results.

**You set `defer_loading` on only a few members.** This field, `false` by default, defers the toolset's definition for tool search, and every enabled member must resolve to the same value. The following entry leaves the other enabled members at `false` and so breaks the rule:

```json
{
  "type": "browser_toolset_20260801",
  "configs": { "navigate": { "defer_loading": true } }
}
```

With the four optional members disabled, set the field on all 27 others.

**Clicks miss when the computer use tool is also declared.** Check which coordinate space the executor applies. The tools can share a request but operate independently. Browser coordinates count viewport pixels, and computer coordinates count pixels of the desktop screenshot.

**Your `javascript_exec` handler expects a `return` statement.** This optional member receives JavaScript in its `text` input as an expression, such as `document.title`, with no `return`. Run it in the page's context and send back the value of the last expression as text.